Asking Claude Opus 5 for concise chat replies addresses one kind of length, and saved files are another. Reports, summaries and Markdown documents that this model writes to disk frequently exceed what earlier models produced. Such files call for their own instruction, one that ties document size to what the task needs, keeps the substance covered, and excludes filler sections, redundant summaries and boilerplate. That instruction is a length calibration for written deliverables, and it belongs in any product where Claude Opus 5 authors documents.